A freelancer finishing a bike shop's repair booking agent pasted her own company's API key into a helper script, although the agent belongs to the shop. The script runs in a `limited` cloud sandbox on Claude Managed Agents (beta, header `managed-agents-2026-04-01`), and two of its Claude API calls now return 403.

Both messages point to a key that another organization owns. A vault or vault credential request that fails for this reason starts with `The organization that sent this request is not allowed from this sandbox.` A memory store, memory, or memory version request starts with `This credential's organization is not allowed from this sandbox or network.` The fix is to move these calls out of the sandbox. Extending `allowed_hosts` does not help, and switching to `unrestricted` networking would let anything in the sandbox leave it.